Rippit is a data platform plugin on the Claude marketplace intended for questions that need more data than Claude can read on its own. Its listing illustrates the scale with three cases: "every account, every conversation, every record across your tools." In such cases Rippit holds the data and runs the analysis over all of it on Claude's behalf.